**When a skill switches off without the member doing it**

A Claude skill that was enabled for an organization member automatically can later be disabled automatically too, with no action from that member. The Claude Compliance API captures this event in the results of `GET /v1/compliance/activities`. The record always includes `actor`, the affected member's `user_id` and a `reason` explaining the change. Its type is `claude_skill_auto_disabled`, and the object name is `ClaudeSkillAutoDisabled`.